`wip_at_machine` and `finished_goods` are two of the five containment locations in the `ncr-writeup` skill of Anthropic's Claude for Manufacturing plugin. `wip_at_machine` is found from `inventory` rows at the cell or machine, plus `production_output`. Its typical action is to stop the next operation and hold parts at the cell, and its usual urgency is immediate. `finished_goods` is found from `inventory` rows at a warehouse or cage location. Its typical action is to move parts to quarantine and tag them with the NCR (nonconformance report) reference, usually the same day.